**One stream or one per turn: where a `StreamResponse` comes from in the Anthropic Java SDK**

`StreamResponse`, in the package `com.anthropic.core.http`, is the object through which Java code reads a Claude reply as it is generated. Two entry points produce it, and they differ in how many the caller receives.

The first is the Messages API method `createStreaming`. It takes a `MessageCreateParams` object and returns a single `StreamResponse<RawMessageStreamEvent>`, where `RawMessageStreamEvent` (from `com.anthropic.models.messages`) represents one event. The parameters come from a builder that sets the model, the token limit as a `long`, and the user's message:

```java
import com.anthropic.core.http.StreamResponse;
import com.anthropic.models.messages.RawMessageStreamEvent;

MessageCreateParams params = MessageCreateParams.builder()
    .model("claude-opus-5-6")
    .maxTokens(64000L)
    .addUserMessage("Write a haiku")
    .build();

try (StreamResponse<RawMessageStreamEvent> streamResponse = client.messages().createStreaming(params)) {
    streamResponse.stream()
        .flatMap(event -> event.contentBlockDelta().stream())
        .flatMap(deltaEvent -> deltaEvent.delta().text().stream())
        .forEach(textDelta -> System.out.print(textDelta.text()));
}
```

The call sits in the header of a try-with-resources statement, and the body narrows each event to its content block delta, then to the text delta, and prints the string.

The second entry point belongs to the tool runner, the SDK helper that executes the tools Claude calls. `toolRunner.streaming()` yields a separate `StreamResponse` for every turn, so an exchange of three turns gives the caller three streams to read. Choosing the streaming form does not turn off tool execution, because the runner still runs the tools.

That convenience has a limit. The runner skips a tool call that `max_tokens` cut off, but it executes a call whose input is invalid JSON. A tool registered with the streaming runner must therefore validate its input itself before doing any work.